An engineer operates a routing service: outside development teams send prompts to her endpoint, and she forwards some of them to Claude under her company's organization. Her company's staff also use Claude for internal code review. She isn't sure whether per-customer registration concerns a service that mostly passes traffic along.

Claude Platform user profiles are meant for anyone who offers Claude in a product or service to people outside their company, and that includes gateways, routers and resellers. A user profile lets Anthropic tell one end customer's requests apart from the operator's and from other customers'. Her outside teams are end customers, so each can get a profile from `POST /v1/user_profiles`, with its ID sent on that team's requests.

The internal code review is her company's own usage, and user profiles are not needed for it. Her account team can clarify any part she's unsure about.